The office manager of a construction firm faces two unwanted asks from staff who use Claude. One integration is simply not planned for this season. The other belongs to a tool that the firm has dropped, and he does not want to be asked about it again.

Deny Connector Request, in the beta Claude API, handles both:

```
POST /v1/organizations/connector_requests/{directory_connector_id}/deny
```

The call denies the organization's Connector Request for one directory connector, identified by `directory_connector_id`, and every member waiting on that connector is denied. With `block`, the connector is also blocked, so that members can no longer ask for it.

For the first integration, the manager sends a plain denial, which turns down everyone who is waiting. For the dropped tool, he denies with `block`, which turns down the waiting members and also stops further requests.